A hospital training coordinator wants three key points on a slide to stand apart as separate boxes, and the first idea that comes to mind is a colored strip down the left side of each. The pptx skill in Anthropic's anthropics/skills GitHub repository, which instructs Claude on building and editing PowerPoint decks, rules that idea out.

Claude is told never to add decorative color bars or accent stripes, because they "read as AI-generated filler". The ban covers four forms:

- header or footer bars spanning the slide width
- vertical sidebar stripes down one edge of the slide
- thin accent stripes along one edge of a card or content block
- single-side borders on rectangles

To set a card (a boxed block of content) apart, the skill recommends a subtle background tint, a drop shadow or an icon. Any of those three would distinguish the coordinator's boxes.